**Why a page published by Claude Code can't reach your API**

If a page that Claude Code published to claude.ai tries to call your API with `fetch`, XHR, or a WebSocket, the call fails. An image hosted on your server won't load either, and neither will a script from a host outside the six permitted public CDNs. To get fresh data, the page can make MCP connector calls, in which claude.ai performs the network request on the page's behalf. The rule behind these failures is the strict Content Security Policy (CSP) that every Claude Code artifact is served under.